**Where the contact details come from**

Amara, a business development lead at a packaging supplier, asks Claude for contacts at companies that visited her site. Names come back, and she is curious where they originated and on what grounds the provider handles them.

She is using the Leadfeeder connector for Claude, and Leadfeeder states its position in the connector's listing. It says the business contact data comes from its B2B (business-to-business) database, which it builds from publicly available sources. It treats this as personal data and gives its legal basis for processing as its legitimate interests under Art. 6(1)(f) GDPR. The interests it names are providing and marketing its services to its users and clients. These are Leadfeeder's own statements. Amara can read more in Leadfeeder's Privacy Center at https://www.leadfeeder.com/privacy/privacy-center/.